Lucía, a maintainer short on time, asked the AI assistant for help in a comment on an outsider's contribution and got no reply. She considers copying the commits into a branch of the main repository so that the assistant will respond.

In anthropics/claude-code-action, the repository for Claude Code Action, the silence is expected. Mentioning `@claude` on a pull request from a fork does nothing there, because the workflow file `claude.yml` skips its Claude job.

The project's contributing guide tells maintainers not to use the workaround that Lucía has in mind: "Don't work around that by pushing the fork's commits to a branch here, because Claude then trusts them as yours." She leaves the commits in the fork and follows the guide's steps for outside contributors without write access: review the changes, select **Approve and run**, and check the result.